**How the vendor-ai-review skill measures a contract against a playbook**

Anthropic's claude-for-legal repository on GitHub includes a plugin called ai-governance-legal. Its vendor-ai-review skill directs Claude through a vendor's AI terms from the buyer's or deployer's side. Thirteen core AI-specific terms are to be checked in every vendor AI agreement:

1. Training on our data
2. Confidentiality of inputs
3. Model changes
4. Output ownership / IP
5. Liability for outputs
6. Incident notification
7. Human review rights
8. Use restrictions
9. Audit / auditability
10. Subprocessors / model providers
11. Data residency
12. Term and termination
13. Stacked-vendor accountability

The method is the same for each term. Claude is told to extract what the contract actually says and set it beside the team's recorded position, which has three levels: standard, acceptable fallback and automatic no. Those positions form the team's playbook and sit under the heading `## Vendor AI governance` in this file:

```
~/.claude/plugins/config/claude-for-legal/ai-governance-legal/CLAUDE.md
```

The skill supplies no default positions of its own; they come from the playbook. Where the playbook is silent on a listed term, Claude is to ask: "Your playbook doesn't cover [term]. What's your default position, your acceptable fallback, and your automatic no?" The answers are added to the same file so that the next review is consistent.

Each comparison is written in a fixed shape. The term name comes first, followed by a severity rating (🟢, 🟡, 🟠 or 🔴) and four fields. "Vendor says" summarizes the contract, and "Our position" is taken from the playbook. "Gap" states the specific delta or the word "Aligned". "Proposed fix" holds specific redline language, meaning proposed edits to the contract, or the words "escalate — outside fallback".